Halfway through approving her Claude agent in Linear, Rosa, an IT administrator, was called into a meeting. She clicked the approve button half an hour later and got the message "Unknown or expired state".

The error comes from a safeguard in the bridge server of the Linear × Claude Managed Agents quickstart. Its OAuth flow uses a single-use `state` value that expires after 10 minutes, so a callback succeeds only if this server started it. Rosa's value had expired while she was away. Restarting the server has the same effect, because it forgets pending states, so a restart between starting the install and the callback also breaks the attempt. The quickstart's setup guide gives the remedy: start again at `/oauth/authorize`. Rosa does that and completes the approval within 10 minutes, without restarting the server.